Contact the Anthropic account team about a new organization first, and accept the terms afterward. The new Claude Platform organization is where the Enterprise Frontier Safeguards (EFS) beta will run. Workloads with protected health information (PHI) stay in the Legacy Zero Data Retention (ZDR) workspace, whose organization must not carry the no-PHI record that Anthropic keeps for organizations confirmed as not processing PHI. This layout is for a company whose Business Associate Agreement (BAA) coverage depends on Legacy ZDR.